`"omitted"` is one of the display values in Claude's thinking configuration, and it is assigned to the `display` field. Its job is to keep thinking text, the written form of Claude's reasoning, away from users. When concealment is the only aim, this is the setting to use on Claude Platform. Turning thinking off is unnecessary for that purpose, and it would lower quality on tasks with several steps.